Ngozi prepares a monthly usage report for her product group and wants to know how much of the agent's output was reasoning. Her logs showed zero for that column on every session, which she did not believe. The logs come from the Claude Agent SDK for TypeScript, and version 0.3.257 dealt with both halves of the problem. It fixed the result message's `usage.output_tokens_details.thinking_tokens`, which had been reporting 0 instead of the session's real count. It also added `thinkingTokens` to `ModelUsage`. That number is a subset of `outputTokens`, so Ngozi does not add the two together, which would count the thinking tokens twice. After upgrading to 0.3.257 or later she reports `thinkingTokens` as a share of `outputTokens`.